An Experimental extension and a Stable extension of the Model Context Protocol (MCP) can share one `ext-<area>` repository, and that repository keeps its name when either extension changes stage. The repository name is not the maturity signal. The signal is the folder holding the specification: `specification/experimental/`, `specification/beta/` or `specification/stable/`. This directory-based scheme was established by SEP-3392, "Extension Lifecycle", created on 2026-09-25, a Final proposal that does not reflect protocol changes made after it was finalized.